A data-analysis copilot was getting 400 errors from the Claude API because its code changed earlier conversation on every turn. The team set an option that made the errors disappear and marked the bug resolved.

They set `prefix_mismatch_behavior: "drop_block"` under `thinking.block_binding`. Preserved thinking requires the conversation before a replayed `thinking` block to be unchanged, and this value drops blocks that fail so the request succeeds. The edit itself remains, along with its costs:

- More output tokens can go to working out again the reasoning that was dropped, and this can recur on every turn when something changes on every turn.
- The prompt cache is invalidated from the first dropped block onward.
- Output quality and latency can be affected.

The bug should be reopened, and the code that alters the history on each turn should be found and fixed.